**Questions and Answers: Where AI Assistant Behavior Comes From**

These answers follow Claude Academy's course on AI capabilities and limitations.

*Does an AI model become polite and helpful by itself?*
No. Helpfulness, politeness and caution are trained in, layer upon layer, and are not emergent magic. Every training stage leaves specific traces in how the system interacts with people. These traces are predictable, and the course names them fingerprints.

*What does a model do after pretraining alone?*
It completes documents. Pretraining consists of predicting "what comes next" over vast quantities of data, and a model at that point has no notion of helping a user.

*Which stage turns it into an assistant?*
Fine-tuning does. It adds assistant behavior over the pretrained model, so that the model reads input as a request, answers instead of rambling on, and turns down harmful asks.

*Does a confident answer mean a reliable answer?*
Not necessarily. Calibration is the match between how confident a model says it is and how reliable it really is, and in AI models that match is loose. The looseness is a fingerprint of fine-tuning, which draws on human judgments about what counts as a good response.

*Can a user avoid these fingerprints by choosing a different model?*
The course states that loose confidence calibration, over-caution, verbosity and sycophancy turn up in every AI model. The practical question it poses is whether a user can see these tendencies when they are affecting work the user actually cares about.